**Worked example: one outflow, three inflows under ASC 845**

The tres-asc845-swap-reprice-skill in the TRES Finance plugin for Claude Code applies equal-value exchange under ASC 845 (Nonmonetary Transactions). For a simultaneous swap, the value of the asset surrendered (outflow) is taken as the best evidence of what the asset received (inflow) is worth, so the inflows are the legs that get repriced.

Take a swap with an outflow of 100 tokens valued at $100. Its inflows are 25 tokens at $25, 25 tokens at $25 and 35 tokens at $35, for a total of $85 across 85 tokens.

The skill finds the gap between outflow fiat and inflow fiat and spreads it by token amount. The existing prices remain the base, and the adjustment is the smallest one needed. For swaps with many inflows, whether there is one outflow or several, the calculation is:

```
difference = totalOutflowFiat - totalInflowFiat
totalInflowTokens = sum(inflow.amount for each inflow)
for each inflow:
    tokenProportion = inflow.amount / totalInflowTokens
    inflow.newFiatValue = inflow.fiatValue + (difference * tokenProportion)
```

The difference here is $100 − $85 = $15.

- Inflow 1: $25 + ($15 × 25/85) = $25 + $4.41 = $29.41
- Inflow 2: $25 + ($15 × 25/85) = $25 + $4.41 = $29.41
- Inflow 3: $35 + ($15 × 35/85) = $35 + $6.18 = $41.18

The inflows now total $100.00 and the clearing account nets to zero. To guarantee an exact match despite rounding, the last inflow in a group receives the remainder. If `totalInflowTokens == 0`, the skill splits the difference equally across the inflows instead.